People doing non-technical knowledge work can hand a task to Claude, grant it access to their local files, and let it finish the job autonomously. Anthropic calls these agentic capabilities, and the product that provides them is Claude Cowork. Local file access and autonomous task completion are the two things that Anthropic's short description of Cowork names.